**Q: The CrowdStrike Falcon Fusion plugin is one big skill that does everything, right?**

No. The CrowdStrike Falcon Fusion plugin in the Claude marketplace splits its work across five specialized skills, which together cover the full lifecycle of a Falcon Fusion workflow. The five are orchestration, authoring, deployment, execution, and lookup file management. The lookup files in question are Falcon Next-Gen SIEM lookup files, which the plugin handles for threat hunting enrichment. A skill router hook in the plugin detects workflow intent and loads the correct skill before Claude starts working.